**What does a brand-new Claude API user profile look like in terms of bans, restrictions and timestamps?**

Anthropic's example response for the beta Create User Profile endpoint (`POST /v1/user_profiles`) shows a new profile with `"enforcement_actions": []`, `"enforcement_status": "unrestricted"` and `"policy_attestations": {}`. Its `created_at` and `updated_at` both read `2026-03-15T10:00:00Z`. The `unrestricted` status applies while no enforcement action is open; the other values are `pending`, `restricted` and `banned`.

Two cautions apply. Without the `platform-efs-attestation-2026-11-05` beta header, `policy_attestations` can be `{}` whatever the profile holds. And `updated_at` doesn't always change when a status that Anthropic reports changes, so read the status itself.